**Where does the Brand Voice discover-brand skill keep the details of how it searches and ranks sources?**

Two reference files hold them. The discover-brand skill, in Tribe AI's Brand Voice plugin for Claude Cowork, points to these for detailed discovery patterns and algorithms:

- `references/search-strategies.md` contains platform-specific search queries, query patterns by platform, and tips for maximizing discovery coverage.
- `references/source-ranking.md` contains source category definitions, ranking algorithm weights, and triage decision criteria.

The first file concerns finding brand materials on connected platforms, and the second concerns triage, which means categorizing and ranking the sources found. Someone curious about the ranking weights should open `references/source-ranking.md`.